`display: "summarized"` changes what a developer reads in a Claude API thinking block, not what gets counted. The `thinking` field shows a summary that keeps the key ideas, while output tokens count the full thinking behind it, and billing follows that count. A different model writes the summary, and the model that did the thinking never receives it.